To look at or change which GitHub repositories a Claude Tag Bundle lets Claude use from Slack, gather an identifier and a credential, beyond the Claude Tag API's general prerequisites. The identifier is the Bundle ID, beginning with `capp_`. The credential needs `write:claude_tag` for changing the repository lists and `read:claude_tag` for reading them. It is an Enterprise Admin API key, set in `ANTHROPIC_API_KEY`. This API is in beta and restricted to Claude Enterprise organizations.